**Q: With the TypeScript Agent SDK, can I tell whether a Bash command was launched in the background on purpose or ended up there because it ran too long?**

Yes, by reading two optional fields on `BashOutput`, the `Bash` tool's result type. `backgroundTaskId` is present for background commands. `timedOutAfterMs` is set when the command reached its timeout and moved to the background rather than starting there explicitly, and its value is the timeout in milliseconds. `timedOutAfterMs` requires Claude Code v2.1.210 or later.

```typescript
import type { BashOutput } from "@anthropic-ai/claude-agent-sdk/sdk-tools";

function report(out: BashOutput) {
  if (out.timedOutAfterMs !== undefined) {
    console.log(`Moved to background after ${out.timedOutAfterMs} ms`, out.backgroundTaskId);
  }
}
```